The chief technology officer of a language-learning company has a board meeting coming up. The directors want a monthly cost figure for running on Amazon instead of Google, a sense of whether the move pays off, and a schedule with the dangers listed.

The last two phases of the Migration to AWS plugin, listed in the Claude plugin marketplace on claude.com, produce those items. Estimate, the fourth phase, projects monthly Amazon Web Services (AWS) costs and includes ROI (return on investment) analysis. Execute, the fifth phase, creates an implementation timeline together with a risk register, a record of the migration's risks. Both follow Discover, Clarify and Design in the plugin's Google Cloud Platform (GCP) to AWS workflow. The listing cautions that AWS pricing is based on current published pricing and may vary over time, a caveat that applies to the board's figures.